A freelance developer has built a small polling tool that runs inside Zoom meetings. It breaks in a different way every day, and she wants one place to look up symptoms.

The Zoom plugin in Anthropic's knowledge-work-plugins GitHub repository, under `partner-built/zoom-plugin`, has one. The plugin is a Claude plugin for planning, building and debugging Zoom integrations. Its `zoom-apps-sdk` skill includes a "Common Issues" page, at `skills/zoom-apps-sdk/troubleshooting/common-issues.md`, that offers quick diagnostics for Zoom Apps SDK problems.

The page has four parts: a diagnostic table that pairs each issue with a cause and a solution, a list of SDK error codes with their meanings and fixes, a diagnostic workflow that branches on the symptom, and runtime debug checks that log supported APIs, the client version and the running context. It also links to a debugging guide and a migration guide.